**Q: I left `system` out of my session override, expecting no system prompt, yet the agent still follows its usual one. What did I misunderstand about Claude Managed Agents?**

Leaving a field out of `agent_with_overrides` means "inherit it". The session takes the value from the agent version it references, which is why your system prompt is still active. To run with a field cleared, send `null`, or `[]` for a list field.

Clearing works without exception for `system` and `skills` only. The other three fields have limits. `model` can never be cleared, and `model: null` returns 400 `agent_model_required`. Clearing `tools` returns 400 when the session's effective `skills` is non-empty. Clearing `mcp_servers` returns 400 while the effective `tools` still holds an `mcp_toolset` that references one of the agent's servers.